**Moving always-on runners to a newer Claude Code**

To get a newer Claude Code version onto self-hosted runners that run as a static set of replicas, begin with the changelog, covering every entry from your current version to the target. Put the new version in place by installing it on the host or rebuilding the image, and restart the runners afterward. This is the upgrade path for a fixed fleet, as opposed to on-demand runners, in self-hosted environments (a public beta for Team and Enterprise plans).